Some fields can be set only on the Claude API request, never on an individual backup model. Putting one in a fallback entry yields the 400 error `fallbacks.{index}: '{field}' is not a supported field. Supported: model, max_tokens, output_config, speed, thinking.`, where the index and field name show what to remove. In the server-side fallback beta, which retries refusals on other models, a `fallbacks` entry is limited to `thinking`, `speed`, `output_config`, `max_tokens` and `model`.